**A locked-down container where script still runs**

Picture a Claude browsing agent whose container has strict egress rules and whose `javascript_exec` is disabled. One route to running script in the open page remains: a `navigate` call whose URL uses the `javascript:` scheme. Neither of those two precautions closes it. With the beta browser toolset for Python and TypeScript, URL schemes pass through the SDK unexamined, which puts the refusal of `javascript:` in your driver, the component you supply to control the browser.